**Where does a branch name go in an Anthropic federation rule? I want pull requests and work-in-progress branches unable to call Claude from GitHub Actions.**

Put it under `claims`, inside the rule's `match` block, using the `ref` claim from GitHub's identity token:

```json
"match": {
  "subject_prefix": "repo:your-org/your-repo:*",
  "audience": "https://api.anthropic.com",
  "claims": {
    "ref": "refs/heads/main"
  }
}
```

Workload Identity Federation (WIF) uses `match` to decide which workflow runs can exchange their GitHub token for an Anthropic access token. Once `ref` is pinned to `refs/heads/main`, pull-request runs and feature branches no longer match. Write the full ref, as it appears in the token, and choose a protected branch. If you release from somewhere other than `main`, substitute your release branch.